**Q: We have a pile of stored recordings to run through Zoom Scribe as a job. What has to be in the request, and how can I point it at the files?**

Batch mode, Scribe's asynchronous option, is submitted with `POST /jobs`. The Scribe skill in the partner-built Zoom plugin (found in `anthropics/knowledge-work-plugins`) names three required parts for that request: `input`, `output` and `config`. For the input there are three modes to choose from, written `SINGLE`, `PREFIX` and `MANIFEST`. As for where the files live, the skill notes that the storage provider currently surfaced in the OpenAPI is `S3`.